Start open or start closed: that is the decision behind outbound network access for containers that Claude Managed Agents runs in Anthropic's infrastructure. Starting open gives full egress, with a general safety blocklist as the one exception, and the policy is named `unrestricted`. Starting closed denies everything until the developer opts in by naming hosts in `allowed_hosts`, enabling `allow_package_managers` or enabling `allow_mcp_servers`, and that policy is named `limited`. Either name goes in the environment's `networking` block.

```json
{
  "networking": {
    "type": "limited",
    "allowed_hosts": ["api.example.com"]
  }
}
```